`--max-findings` sets how many findings Claude Code's `/code-review` command reports, and it requires v2.1.288 or later. Given a number `n`, the review reports up to `n` findings in place of its usual limit. Given `all`, it lifts the limit. One ceiling remains: a review that reports through the `ReportFindings` tool, as it does in a host application that requests the findings list such as the desktop app, reports at most 32.

```text
/code-review --max-findings 10
```